**Can a mod change Claude's question dialog in the Claude Code VS Code extension?**

*I hook `AskUserQuestion` and pass modified props to `next`. In VS Code the card looks untouched. Why?*

`AskUserQuestion` is the render site for the dialog Claude opens to ask you a question. In the VS Code panel, the question card stays the panel's own, and props you pass to `next` have no effect on it. What you can do is add elements, which the panel draws above the card. Return a tree that holds the reference from `next(e)` exactly once, with your elements before it:

```javascript
on('ui.render', { component: 'AskUserQuestion' }, async ($, e, next) => {
  const { Box, Text } = $.ui.resolve(e)
  const theirs = await next(e)
  return Box({ flexDirection: 'column', children: [Text({ children: ['Note from my mod'] }), theirs] })
})
```